`Budget` is the parameter of `client.Beta.Sessions.Create` that gives a Managed Agents (beta) session a budget in the C# SDK. It contains `MaxListCost`, which has an `Amount` and a `Currency`. `Amount` is a string counted in cents, so `"2500"` with `"USD"` means $25.00.

```csharp
var session = await client.Beta.Sessions.Create(new()
{
    Agent = agent.ID,
    EnvironmentID = environment.ID,
    Budget = new() { MaxListCost = new() { Amount = "2500", Currency = "USD" } },
});
```